A support-tools developer notices that his chat app announces "Done!" whenever a Model Context Protocol (MCP) server answers a tool call. Some of those bookings never went through, because the server was still waiting for the user's confirmation.

In MCP protocol version 2026-07-28, the `resultType` field of the result tells the two cases apart. A `resultType` of `"input_required"` marks an `InputRequiredResult`: the client must provide additional input before the server can complete the request. His client should then show the elicitation request (the server's question for the user) from `inputRequests` and retry the call with the answers.

A `resultType` of `"complete"` indicates that the request completed successfully, as on this final `CallToolResult`:

```json
{
  "resultType": "complete",
  "content": [
    {
      "type": "text",
      "text": "Booked flights EX101 and EX102 and a sea view room at the beachfront hotel."
    }
  ]
}
```

The success message belongs to the `"complete"` case.